**Walkthrough: From Draft to Test for an NDA Review Skill in Claude Code**

Suppose a developer is building a skill, a set of custom instructions in a SKILL.md file, that helps Claude review NDAs. Anthropic's November 19, 2025 guide to creating Skills uses an NDA review skill as one of its testing examples, and its general advice shapes each stage below.

**Drafting.** The developer organizes the instructions under markdown headers for overview, prerequisites, execution steps, examples, error handling and limitations. Options go in bullet points and examples go in code blocks, so the text stays structured, scannable and actionable. If the workflow is complex, it is split into discrete phases with clear inputs and outputs. The draft includes concrete examples of correct usage and says what the skill cannot do, which the guide recommends to prevent misuse and manage expectations. Additional reference files and assets can be included for further guidance.

**Placing the file.** Claude Code expects a `skills/` directory in the plugin or project root, holding skill folders that contain SKILL.md files. The guide's example layout gives the path `my-project/skills/my-skill/SKILL.md`. According to the guide, Claude discovers and uses such skills automatically when the plugin is installed.

**Testing before deployment.** The developer first runs normal operations, meaning typical requests the skill should handle perfectly. Edge cases come next, such as missing data, unexpected file formats or ambiguous instructions, where the skill should return degraded but useful output or explain what it needs to proceed. Last are out-of-scope requests such as "review this employment agreement" or "analyze this lease," for which the skill should stay dormant.